`"user"` is the Claude Agent SDK setting source for files under `~/.claude/`. It loads the user `settings.json`, the user CLAUDE.md, and the rules matching `~/.claude/rules/*.md`. It also loads user skills from `~/.claude/skills/`, commands from `~/.claude/commands/`, and subagents from `~/.claude/agents/`. Select it through `setting_sources` in Python or `settingSources` in TypeScript.

```python
from claude_agent_sdk import ClaudeAgentOptions

options = ClaudeAgentOptions(setting_sources=["user"])
```